**We've had Skills disabled for our Claude Team organization for a while. My understanding is that the setting has no effect on plugins in the desktop app. Still true?**

That changes on November 30, 2026. From that date, on Team and Enterprise plans, disabling Skills for an organization also blocks plugins in the Claude Desktop app, and plugins stop working in Claude Cowork and the Code tab. The reason is that skills become packaged into plugins as part of Claude's unified Plugins experience.

Claude web and Claude Code already work this way, so the update brings Claude Desktop in line with them. If your organization wants to keep plugins in Claude Desktop, Skills need to be turned on before November 30.